**If a thread isn't permitted to use its model, do its scripts keep working in the background?**

They don't. For a Claude Managed Agents (beta) session with async tools, the relevant event is an `exhausted` error, meaning a `session.error` whose `retry_status` has the type `exhausted`. When that error occurs because the thread isn't allowed to run, or isn't allowed to use its model, it isn't a stop. Most stops leave scripts open, but here the server ends the thread's scripts and closes their calls by writing results with `is_error` set to `true`. Calls that were waiting on you are closed too, and answering one afterward has no effect on that call.